**Q: I already have a JSON schema written out by hand. Can I give it directly to the streaming call in Anthropic's Python SDK, and does it matter which version I run?**

Yes, provided your version is recent enough. The Anthropic Python SDK began allowing a raw JSON schema to be passed to `messages.stream()` in version 0.76.0, released on 2026-01-13. If you are on 0.75.0 (2025-11-24) or anything earlier, upgrade first.

Version 0.76.0 also included a second change with streaming in its name: the client added support for binary request streaming. That was a distinct client feature, listed separately from the raw schema support in `messages.stream()`.